**Keeping token counts out of usage totals**

When adding up token usage from Claude OpenTelemetry traces, skip the number that a token-counting call returns, because it doesn't represent usage. To read that number, or the model named in the request, look at the Anthropic SDK's span for `POST /v1/messages/count_tokens`, since the Claude API's span has neither. On the SDK's `anthropic.messages.count_tokens` span, the model is in `gen_ai.request.model` and the integer count is in `anthropic.message.count_tokens.input_tokens`.